**I'm new to Claude Code's config files. Where do I tell auto mode to do its checking with Sonnet 4.6, and what exactly do I type?**

Add an `env` entry to `~/.claude/settings.json` that sets `CLAUDE_CODE_AUTO_MODE_MODEL` to the full model ID for Claude Sonnet 4.6:

```json
{
  "env": {
    "CLAUDE_CODE_AUTO_MODE_MODEL": "claude-sonnet-4-6"
  }
}
```

This needs Claude Code v2.1.302 or later. It changes the classifier, which is the model that reviews actions in auto mode in place of permission prompts. If `/status` lists `Auto mode server` as `Enabled`, expect the server to review actions instead, apart from the ones it skips. An Anthropic-configured classifier model also takes priority over the variable.